Cucumber Studio MCP is a Model Context Protocol server in the Claude plugin marketplace, and three of its tools deal with action words, one of the data types that it retrieves from Cucumber Studio's testing platform. The tools are named `cucumberstudio_list_action_words`, `cucumberstudio_get_action_word` and `cucumberstudio_find_action_words_by_tags`.